An assistant that must discuss developments from spring 2026 needs a model whose dependable knowledge extends that far. Claude Opus 5.6 and Sonnet 5.6 (October 2026) and Claude Fable 5.2 and Haiku 5.5 (June 2026) all do. Claude Sonnet 4.6 does not: its training data ends in January 2026, and its knowledge is most extensive and reliable only through August 2025. That last date, like the four above, is the model's reliable knowledge cutoff.